**Requirements and sign-in for the Cloverleaf integration for Claude**

The Cloverleaf integration for Claude requires a Cloverleaf account with completed assessments, meaning the personality and strengths assessments from which its coaching is drawn. Users connect through OAuth, a secure browser sign-in, so there are no API keys to manage. Cloverleaf's listing in the Claude marketplace says that connecting takes seconds.